Nadia, a backend developer, messages Claude privately about a repository on her company's self-hosted GitHub. An admin granted that repository to her team's channel, so she expects the grant to decide what Claude can open in her private conversation too.

Claude Tag uses a different source of access here. In a one-to-one direct message, repositories on a registered GitHub Enterprise Server host are reached through the sender's own GitHub Enterprise account. The grants in a bundle, which make repositories available in the channels where that bundle applies, aren't what counts. For Nadia, Claude adds the repository to the DM session only if her account has push access to it and the company's GitHub App installation on the instance includes it. If she hasn't connected her GitHub Enterprise account on claude.ai, Claude sends her a link.